**If I connect Bling to Claude with Bling MCP, do my Bling user permissions still apply?**

Yes, according to the plugin's listing in the Claude marketplace. Under "Security & Governance," the listing for Bling MCP, the Model Context Protocol connector for Bling ERP accounts, says that authentication requires direct OAuth login. It describes that login as "strictly respecting your existing user permissions and LGPD privacy standards." The listing also states that your ERP data remains secure, with Bling as your single source of truth. These security statements are the listing's own claims about how the plugin handles access and data.